A bird-watching app identifies species from users' field notes, and its maintainer is moving it from Claude Opus 5.5 to Claude Opus 5.6. Since it's only one version up, she assumes the new model's restrictions concern people on older models and plans to swap the ID to `claude-opus-5-6`.

The Claude Opus 5.6 request rules hold for every starting model, including Claude Opus 5.5, and a Messages API request that breaks one can return a 400 error. Her pre-switch audit has nine items:

* the data retention requirement
* `thinking`: omitted or type `"adaptive"`
* history: earlier turns unchanged when thinking blocks are sent back
* `tool_choice`: type `auto` or `none`
* no `temperature`, `top_p` or `top_k`
* no prefilled assistant turn ending `messages`
* computer use through `computer_toolset_20260801`
* a supported advisor for the advisor tool (beta)
* only permitted models in `fallbacks` (beta)